An astronomy club volunteer has a working Python script that answers members' questions with Claude Opus 5.6. It repeats the same observing guide in every call, and he wants to cut that cost without restructuring anything.

One way to start with prompt caching, which lets the API resume from a previously processed prompt prefix, is to add one argument to the existing call. A top-level `cache_control={"type": "ephemeral"}` turns on automatic caching, which covers all content up to and including the last cacheable block.

```python
client = anthropic.Anthropic()

response = client.messages.create(
    model="claude-opus-5-6",
    max_tokens=1024,
    cache_control={"type": "ephemeral"},
    system="You answer questions using the club's observing guide.",
    messages=[
        {"role": "user", "content": "How do I find the Andromeda Galaxy?"}
    ],
)
print(response.usage.model_dump_json())
```

The full guide would go in `system`. The last line prints the response's usage as JSON. When a later request shares the same prefix, the cached content is reused automatically.